**Odd bug since leaving Claude Haiku 3: a lookup keyed on a tool argument misses, though the logged value looks identical. Ideas?**

Check the end of the string for a newline. When code moves from Claude Haiku 3.5 or an earlier Haiku model to Claude Haiku 5.5, string parameters in tool calls can carry trailing newlines, and an exact match against a value without one fails. A newline is easy to miss in a log.

Make the comparison tolerant of it. In Python:

```python
def same_value(tool_param: str, expected: str) -> bool:
    return tool_param.rstrip("\n") == expected

same_value("refund\n", "refund")  # True
```

Apply the same treatment wherever a tool call's string parameter is matched exactly, including dictionary keys and equality checks.